**Adding secrets to a request as it leaves the sandbox**

A request can leave a sandbox carrying a placeholder that is rewritten on the way out, in a header or query string and, optionally, in a body or WebSocket message. It can also be re-signed with SigV4 or use an OAuth token grant, including one exchanged for the supervisor's SPIFFE JWT-SVID. Providers attach to a sandbox and `credential_binding` ties an endpoint to one, and a supervisor unable to enforce such bindings gets no static credentials from the gateway. The openshell-policy architecture document in claude-quickstarts attributes these egress features to NVIDIA OpenShell 0.1.2's supervisor.